A bookkeeper at a small investment club receives screenshots of trade notices and retypes the numbers into a spreadsheet each evening. She knows some Python and would like a script that reads a picture and returns fields she can work with.

The Claude Cookbook's LlamaIndex multi-modal notebook, published March 8, 2024, covers this job with LlamaIndex's `MultiModalLLMCompletionProgram`. It joins four ingredients into one Python callable: a Pydantic class describing the result, the loaded images, a prompt template, and an `AnthropicMultiModal` LLM, which is LlamaIndex's Anthropic class for image understanding.

```python
from pydantic import BaseModel
from llama_index.core import SimpleDirectoryReader
from llama_index.core.program import MultiModalLLMCompletionProgram
from llama_index.multi_modal_llms.anthropic import AnthropicMultiModal

class TickerInfo(BaseModel):
    """List of ticker info."""
    direction: str
    ticker: str
    company: str
    shares_traded: int
    percent_of_total_etf: float

class TickerList(BaseModel):
    """List of stock tickers."""
    fund: str
    tickers: list[TickerInfo]

image_documents = SimpleDirectoryReader(input_files=["ark_email_sample.png"]).load_data()

prompt_template_str = """\
Can you get the stock information in the image \
and return the answer? Pick just one fund.
Make sure the answer is a JSON format corresponding to a Pydantic schema. The Pydantic schema is given below.
"""

llm_program = MultiModalLLMCompletionProgram.from_defaults(
    output_cls=TickerList,
    image_documents=image_documents,
    prompt_template_str=prompt_template_str,
    multi_modal_llm=AnthropicMultiModal(max_tokens=300),
    verbose=True,
)
response = llm_program()
```

In the notebook's run, `response` came back as a filled `TickerList`.